**I tried reusing our existing research orchestrator as a helper for a new agent and got a 400 validation error. Its ID is correct. Why the rejection?**

Your research orchestrator has `multiagent` set in its own definition, and that makes it ineligible. Claude Managed Agents (beta) allows only one level of delegation: an agent can hand work to the agents it lists, but those agents can't be delegating agents themselves. If you reference an agent with `multiagent` set, the create or update request fails with a 400 validation error. Moving the entry won't help, since the rule covers both `subagents.predefined_agents` and `workflows.predefined_agents`. List agents that have no `multiagent` block instead. These lists come with the `multiagent_20261001` type, which isn't available on Amazon Bedrock.